Should old reasoning be deleted before a model upgrade? A developer moving a lab-notebook assistant from Claude Opus 5 and Claude Fable 5.1 to Claude Fable 5.2 has drafted a script that strips it from stored threads.

The script is unnecessary. Under preserved thinking, Claude Fable 5.2 and Claude Mythos 5.2 read each other's `thinking` blocks. They also read blocks from Claude Opus 5.5, Claude Sonnet 5.5, Claude Haiku 5.5, Claude Fable 5.1, Claude Mythos 5.1, Claude Opus 5, Claude Fable 5, Claude Mythos 5 and earlier Opus, Sonnet and Haiku models. Moving from any of those is an upgrade that keeps the reasoning, on every platform that offers both models.

The developer changes the `model` field and replays the history unchanged. An `input_transformations` value of `[]` in the response confirms that no block was dropped.